Eight package ecosystems become reachable together from a `limited` Claude Managed Agents (beta) sandbox. Ubuntu apt gets `archive.ubuntu.com`, `security.ubuntu.com` and `ppa.launchpad.net`. PHP gets `packagist.org` and `repo.packagist.org`, and Ruby gets `rubygems.org` and `index.rubygems.org`. Java builds reach `repo1.maven.org`, `repo.maven.apache.org`, `services.gradle.org`, `plugins.gradle.org` and `plugins-artifacts.gradle.org`. Go has `proxy.golang.org` and `sum.golang.org`, while Rust has `crates.io`, `index.crates.io`, `static.crates.io` and `static.rust-lang.org`. Python uses `pypi.org` and `files.pythonhosted.org`, and Node.js uses `registry.npmjs.org`, `registry.yarnpkg.com` and `nodejs.org`. Anthropic may alter these hosts. The networking field that opens them is `allow_package_managers`, set to `true`.